**I'm new to the Model Context Protocol and want to contribute, maybe even become a maintainer one day. Where do I start?**

SEP-1302, the MCP governance proposal created on 2025-08-05 (Final, preserved as a historical record), lays out four steps using Interest Groups (IGs, which discuss problems) and Working Groups (WGs, which produce deliverables):

1. Join the Discord, follow the conversation in the IGs relevant to you, attend live calls and participate.
2. Offer to facilitate calls, and contribute your use cases to SEP proposals and other work.
3. Once you're comfortable contributing to deliverables, contribute to WG work.
4. Keep this up for a period of time so that WG maintainers notice you and nominate you as a new maintainer.

Facilitating a group doesn't by itself give you a maintainership role.